**Claude Tag setting: `model`**

`model` selects the model Claude uses in Claude Tag. It is a string of 1 to 128 characters containing either a model's identifier or the name of a model line, and the organization must be entitled to that choice for Claude Tag. Null clears it, as in the beta Set Up Slack Channel body below. When no settings level, such as the Slack channel or its workspace, sets a model, Claude uses the product's default model.

```json
{
  "slack": {"channel_id": "C0456EFGH", "workspace_id": "T0123ABCD"},
  "settings": {"model": null}
}
```